Same-role merging is how the Claude Messages API handles two neighboring entries that have an identical `role`. A pair of `user` messages in a row raises no error, and neither does a pair of `assistant` messages. The API reads each such run as one combined turn. In this Python request, both entries form a single user turn.

```python
response = client.messages.create(
    model="claude-opus-5-6",
    max_tokens=1024,
    messages=[
        {"role": "user", "content": "Here is my draft title: Winter Roads."},
        {"role": "user", "content": "Suggest three alternatives."},
    ],
)
```